Priya teaches high school chemistry and writes code on weekends. She has fixed a small bug in one of the plugins in Anthropic's claude-tag-plugins repository on GitHub, which connects @claude to common SaaS services. Before submitting it, she worries that she will have to answer questions about the fix for years.

The project's Individual Contributor License Agreement v2.2 (the file CLA.md) addresses this in Section 6, "Support and Warranties." Contributors are not expected to provide support for their Contributions, except to the extent they want to. A Contribution is an original work of authorship that a contributor intentionally submits to Anthropic, PBC for inclusion in, or documentation of, its products.

Section 6 states the choices in one sentence: "You may provide support for free, for a fee, or not at all." Priya can answer questions without charge, ask to be paid for her help, or decline to help.